**Q: At what point in a `/pre-meeting` run does the request to save a portfolio come up?**

As late as possible while still before the save. The `/pre-meeting` skill in Anthropic's Claude for Financial Advisors plugin has Claude wait until the portfolio analytics platform has returned the advisor's saved-portfolio listing and the security search that resolves each position. The request shares a message with any question still open, such as a proxy or exclusion for a position that wouldn't resolve, and goes last so that a bare "yes" plainly answers it. Claude then ends its turn. Where the advisor is being asked which existing saved portfolio to use, that question's option to save a new one serves as the request instead.